Strict security requirements in financial services, reliability for mission-critical applications, and a way to link several business systems were what mattered when one portfolio monitoring company compared AI platforms. Its team judged that Anthropic's commitment to AI safety matched the first, that Claude offered the second, and that the Model Context Protocol provided the third. On those grounds, Anthropic's case study says, Chronograph selected Claude Enterprise over the alternatives.